**We just got a contract from an AI vendor. How do I get Anthropic's AI Governance legal plugin to look at it, and what do I get back?**

Run the vendor review command of the AI Governance plugin (`ai-governance-legal`, from Anthropic's claude-for-legal repository) and follow it with the vendor or the file. The plugin's README uses this example:

```
/ai-governance-legal:vendor-ai-review openai-terms.pdf
```

The review returns three things: a term-by-term comparison of the agreement against your team's positions, proposed redlines, and the gaps that should be escalated. Those positions come from the practice profile the plugin learns from your AI policy, a reference impact assessment and your key vendor AI agreements. As with everything the plugin produces, the result is a draft for attorney review and not a legal conclusion.